**We shipped a shorter system prompt last sprint. Is there org-level Claude data that tells me whether it helped, beyond what we log from responses?**

The Usage and Cost API covers that case. It gives precise token counts and usage patterns, so you don't have to rely solely on counting tokens from responses, and it lets you monitor product performance and measure whether a change to the system improved it.

Engineers also use it to set up alerting and to optimize prompt caching or specific prompts so that allocated rate limit capacity is used efficiently. The usage endpoint is `/v1/organizations/usage_report/messages`, and it requires Admin API credentials. This API is legacy and supported for Claude Console organizations. A new integration should use the Usage and Cost Analytics API (beta).